**Console settings stop reaching the terminal and VS Code**

Developers at a ticketing company sign in to the Enterprise Admin Console from Claude Code. Their administrator, Jun, followed a guide for Claude Desktop on third-party (3P) and put a new policy file with one key on a pilot laptop. The pilot developer then reported that Claude Code in her terminal and in VS Code no longer followed the settings Jun had made in the console.

This is a side effect of new Claude Code managed settings, the administrator policy for Claude Code that is separate from the Claude Desktop configuration. Where developers sign in to the Enterprise Admin Console from Claude Code, the managed settings must also name the organization. If they don't, Claude Code in the terminal and in VS Code ignores the console settings. Jun names the organization in the managed settings alongside the key before deploying more widely.